# Decision guide: keep or clear "Block requests that mint new credentials"

Google Cloud identities in Claude Tag's federated agent access have a checkbox named **Block requests that mint new credentials**. It starts out on. While it's on, Agent Proxy stops requests to Google endpoints that mint or deliver credentials, including over gRPC, before Google receives them and whatever IAM would permit.

**Does Claude need a service that the block refuses entirely?** For a long list of services, every request is refused, whether the service name is in the host or in the path. The list includes Security Token Service, IAM, IAM Service Account Credentials, API Keys, Secret Manager, Cloud KMS, Cloud SQL Admin, AlloyDB, Cloud Build, Cloud Tasks, Cloud Scheduler, Workflows, Google Kubernetes Engine, Dataproc, Cloud Shell, and the Google Workspace Admin SDK. This is current behavior and may change.

* **No.** Keep the default.
* **Yes.** Remove the identity in the **Cloud roles** table, then connect it again with the checkbox cleared. From then on you rely on IAM alone. The new connection has no **Path prefixes** limits until you set them again.

**Can broad IAM grants stay if the block is on?** They shouldn't, because the block is best effort and isn't a substitute for least-privilege IAM. It may miss some calls that create or read keys, passwords, or tokens, or that change who has access. Google's Model Context Protocol (MCP) endpoints are one example: on services that the block doesn't refuse outright, it doesn't inspect the tool calls sent there, and such a call can accomplish what a refused request would have.